**Q: If I port my agent-creation script from api.anthropic.com to AWS or Google Cloud, do I need to rewrite the payload?**

No. Anthropic's Create Agent examples (Managed Agents beta) use the same JSON body on all three platforms, along with `anthropic-version: 2026-10-21` and the required `anthropic-beta: managed-agents-2026-04-01`. Only the URL, the authentication and the workspace handling change:

- **Claude API:** `https://api.anthropic.com/v1/agents`, with `Authorization: Bearer $ANTHROPIC_API_KEY`. The example names no workspace.
- **Claude Platform on AWS:** `https://aws-external-anthropic.$AWS_REGION.api.aws/v1/agents`, with SigV4 signing and the workspace in the `anthropic-workspace-id` header.
- **Google Cloud (Anthropic managed):** `https://claude.googleapis.com/v1/projects/$ANTHROPIC_GOOGLE_CLOUD_PROJECT/locations/global/workspaces/$ANTHROPIC_GOOGLE_CLOUD_WORKSPACE_ID/invoke/v1/agents`, with a bearer token from `gcloud auth application-default print-access-token` and the workspace in the path.